A customer-managed key is an encryption key that you create in your own key management service and register with Anthropic. When it is used with Enterprise Frontier Safeguards (beta) on Claude Platform, its audit log shows calls from Anthropic once the key takes effect. The log doesn't show one call for each request that the workspace sends.